**General file work versus a specialist field**

A team using the Claude API may need two different things. For document creation, data analysis and file processing, Anthropic already provides the expertise as pre-built Agent Skills, which extend what Claude can do. Knowledge particular to the team's own field, such as logistics, can be added by building a custom Skill. For worked examples of that second path, the team can turn to the Agent Skills Cookbook.